**Timing decides which error a duplicate turn gets**

Sending the same turn twice on a Claude API message thread (beta) fails with status 400, since each response `id` allows a single continuation:

```json
"thread": {"type": "continue", "previous_message_id": "<previous id>"}
```

If the other request, typically the client's earlier try, is unfinished, wait and continue from the `id` it returns, or replay (resend the full conversation in a new create request). That case is `thread_continue_in_flight`. If the `id` has already been used, move to the newest response `id`, and replay when that response never reached the client. That case is `thread_already_continued`.